**Building a team of agents when the platform is Amazon Bedrock**

A developer who wants one Claude Managed Agents agent to delegate to others on Amazon Bedrock has to plan without advisor models, because that platform does not offer them. The delegation setup is narrower too: the agent works with the agents it lists and cannot start workflow runs, as the only accepted form lacks that ability. Write the agent's `multiagent` field as `{"type": "coordinator", "agents": [...]}`; Amazon Bedrock takes the `coordinator` type and no other.